Every night, an agent for a community theater tries to upload the next rehearsal schedule through the Claude API, and every night it gets a 404. The volunteer developer has checked the file name, regenerated the document and added a retry loop, all on the assumption that something is missing.

The response is misleading. The upload comes from code in a `limited` cloud sandbox on Claude Managed Agents (beta, header `managed-agents-2026-04-01`), where file upload and download requests can return a 404 whose message does not name the cause. It can therefore look just like a missing file.

The thing to check is which organization owns the API key used for the request. If another organization owns it, as might happen with a key borrowed from a contractor, the developer should move the upload call out of the sandbox. Downloads that return 404 need the same check.